**A colleague wrote `"telegram@claude-plugins-official"` as a plain string in our Claude Code `allowedChannelPlugins` list. I thought entries had to be objects. Is it valid, and is it safe on older installs?**

Both forms are valid in this managed setting, which lists the channel plugins that can push messages into sessions. An entry is either an object with `marketplace` and `plugin` strings or a `"plugin@marketplace"` string, which Claude Code treats as the equivalent object. These two entries mean the same thing:

```json
{ "marketplace": "claude-plugins-official", "plugin": "telegram" }
```

```json
"telegram@claude-plugins-official"
```

The string form requires Claude Code v2.1.267 or later. Earlier versions reject the whole `allowedChannelPlugins` value when it contains a string entry, not only that entry. Use the object form if some machines run an older version.